The stop reason `end_turn` on a `session.status_idle` event marks finished work in Claude Managed Agents (beta) only under specific conditions when workflow runs are involved. A workflow run is one execution of an agent-written program that runs many agents. First, each run that you saw created must have sent its `workflow_run.status_ended`. Second, the `end_turn` idle must arrive after that point, and it must not be the product of your own request, such as an interrupt. An idle event that fails either test does not show that the work is complete.